Each JWT that Claude Tag exchanges for an access token can be valid for as little as 1 second or as long as 3,600 seconds. To return the period to 300 seconds, an update sends null; omitting the field keeps the current value. The setting is `jwt_lifetime_seconds`, inside the `auth` object of an `oauth2_jwt_bearer` Bundle credential, and it is changed with the beta Update Bundle Credential endpoint of the Claude API. Such a change has to include `private_key`.